**Do I need some special query syntax to get answers out of Productboard through Claude?**

You don't. The listing for the Productboard connector in the Claude marketplace says you ask a question in plain language and Claude answers from your own product data. That data is what your team keeps in Productboard, a product management platform for customer feedback, features and initiatives, and specs. The answer can draw only on what your account can view, because Claude sees only what you can see in Productboard. Your workspace admin also has to turn on MCP access before the connector is available to use.